Screen failures, in the NIH-FDA Phase 2/3 clinical trial protocol template, are participants who consented to the trial but did not meet one or more required criteria during the screening procedures. The template's example text describes them as participants who consent "but are not subsequently randomly assigned to the study intervention or entered in the study." Section 5.4 of a protocol should indicate how screen failures will be handled, including, when applicable, the conditions and criteria under which re-screening is acceptable. Anthropic's clinical-trial-protocol skill in the anthropics/healthcare repository includes the template.